**2xx responses from Claude Code HTTP hooks**

A 2xx response from a Claude Code HTTP hook is handled according to its body, except on events with their own failure contract, such as `WorktreeCreate`:

* **Empty body**: success, equivalent to exit code 0 with no output.
* **JSON object**: parsed with the JSON output schema that command hooks use. Failing schema validation is a non-blocking error.
* **Anything else, such as plain text**: a non-blocking error, and Claude Code doesn't add the text to Claude's context.